Working from a hotel network, a consultant is installing the Claude desktop app (beta on Linux) on her Ubuntu laptop. The step that checks Anthropic's signing key answers `no valid OpenPGP data found`.

During setup of Anthropic's apt repository, `gpg --show-keys` can print either that message or `No such file or directory`. Both point to the download: it failed, or it returned the wrong content.

The repair has three steps. She first confirms that her network can reach `downloads.claude.ai`. Then she reruns the download, and finally she repeats the check:

```bash
sudo curl -fsSLo /usr/share/keyrings/claude-desktop-archive-keyring.asc https://downloads.claude.ai/claude-desktop/key.asc
gpg --show-keys /usr/share/keyrings/claude-desktop-archive-keyring.asc
```

She moves on to registering the repository once the only fingerprint shown is `31DDDE24DDFAB679F42D7BD2BAA929FF1A7ECACE`.